`delete:compliance_user_data` treats a chat's artifacts in two ways. When an Enterprise Admin API key with this scope deletes a chat, the chat's code artifacts stay in place and its other artifacts are deleted along with it. Code artifacts, of which Claude Docs documents are one example, can still be removed, since the scope covers deleting them as well as files, projects, and project documents. The Compliance API must be on for any of these deletions.